A furniture retailer's support bot answers from PDF assembly guides full of exploded diagrams. The developer wants each answer to point to its origin, and notices that pointers refer to written steps but never to the drawings.

This is a limit of the Claude API's citations feature: Claude can cite text but not images, and that includes images inside PDFs. For a PDF with `citations.enabled=true`, the API extracts the text and chunks it into sentences, and those sentences are what citations can reference. A written instruction in a guide is citable, while a diagram showing which bolt goes where is not. If a detail appears only in a drawing and must be citable, the retailer needs to supply it as text in a document, such as a plain text document describing the diagram.